**Which role does a tool result message use?**

The output comes from my function and not from a person, so I figured there must be some special role for it.

With the Claude API, a tool result travels inside a message whose role is `"user"`. The message's content is a list containing the tool result block, and you append it to your message history. In Python:

```python
messages.append({
    "role": "user",
    "content": [{
        "type": "tool_result",
        "tool_use_id": response.content[1].id,
        "content": result,
        "is_error": False
    }]
})
```

In this snippet, `messages` is the conversation history, `response.content[1]` is the tool use block in which Claude requested the call, and `result` is your function's output as a string. The `"type": "tool_result"` entry identifies the block as tool output.